Signing in to the `ant` CLI with the `org:admin` scope, which lets a token manage a Claude Console organization, has two prerequisites for a person. The person must hold the admin role in that organization, and the installed CLI must be the latest version. This command prints the installed version:

```bash
ant --version
```

Compare its output with the newest release listed at https://github.com/anthropics/anthropic-cli/releases.